Writing a polished model review to show Claude has stalled a developer at an indie video game storefront. Each game page needs a blurb and a recommendation, and nobody on the team has time to author a perfect specimen.

The sample does not have to be realistic. Constraining with examples means showing Claude the output wanted, and Anthropic's competitor template does it with stand-ins. The name is a dummy, `<name>Rival Inc</name>`, and other fields briefly say what belongs there. Two of them set lengths: `<overview>A 50-word summary.</overview>` and `<strategy>A 30-word strategic response.</strategy>`. A storefront version takes a minute to write:

```text
Output following this example format:

<game>
  <name>Sample Quest</name>
  <blurb>A 40-word summary.</blurb>
  <best_for>A 15-word note on who will enjoy it.</best_for>
</game>
```

The tags show the layout, and the placeholder text states the target length for each field.